**`isLocalDevMcpEnabled`, `managedMcpServers`, `allowedPluginMcpServers`, and `deniedPluginMcpServers`**

`isLocalDevMcpEnabled`, `managedMcpServers`, `allowedPluginMcpServers`, and `deniedPluginMcpServers` are the four Claude Desktop settings that decide which MCP servers load in an SSH remote session, the kind of session whose Claude Code engine runs on an SSH host. They work there the same way that they work for a local Code session on the user's device.